The eval-audit-and-sweep skill, a Claude Code skill for auditing an eval and sweeping it across models, recommended a specific grid as of early 2026. It took the latest model in each family: `claude-haiku-4-5`, `claude-sonnet-4-6` and `claude-opus-4-7`. Thinking was either off or adaptive, and effort was `low`, `medium` or `high`. The same task set was run in 3 independent trials, which were averaged. A cell is one combination of model and parameters, and the grid produced 2 Haiku cells, 6 Sonnet cells and 6 Opus cells, for 14 cells per trial.